**Who can unblock a skill or clear its Caution warning**

Clearing a **Blocked** result or removing a **Caution** warning from a skill or plugin in a Claude Enterprise organization takes specific permissions. You must be the Primary Owner or an Owner, or hold a custom role whose **Libraries** setting is **Can manage**. Even with that access, the override works only on versions whose banner offers it. Both outcomes come from the same action, called allowing a version past the skill and plugin security scan.